**Allowing, denying or editing a Claude Code tool call from your own tool**

To let a call through, reply with the text `{"behavior": "allow"}`. To block it with a reason, reply with `{"behavior": "deny", "message": "<reason>"}`. Altering the input takes an `updatedInput` field on the allow object. Claude Code versions v2.1.86 through v2.1.206 required `"updatedInput": {}` on an allow that left the input unchanged. Each reply goes in a single text block, the format Claude Code expects from the tool named by `--permission-prompt-tool`.